Scrolling through line after line of raw JSON, the developer of a climbing-gym membership bot tries to work out which test questions Claude handled badly. She ran `/claude-api build-eval`, the claude-api skill's workflow for building an eval (test inputs, a runner and a grader), and she opened `results.jsonl` because it looked like the output.

That file is only an implementation detail. The workflow's deliverable is an HTML page at `.claude/hillclimb/<flow>/report.html`, where `<flow>` names the app flow being measured. The per-case detail lives in the report, and each row links to the transcript of that case, so she can go from a low score on a question about freezing a membership straight to the conversation behind it. When the gym's manager asks how the bot did, she sends the `report.html` path with a one-line headline, such as the baseline score and the number of cases.